**My Managed Agents session threw `session.error` on a web tool setting that the API accepted earlier. Will it retry by itself?**

No, it will not retry. In Claude Managed Agents (beta), the `web_search` and `web_fetch` settings are validated when you create or update an agent, but acceptance at that moment is not the last check. The session examines the configuration a second time when it first initializes the tool. A setting that passed earlier and has since stopped being valid causes the session to emit a `session.error` event and go back to `idle`, with no automatic second attempt. Correct the setting by updating the session's tools, make the same fix on the agent, and send a new `user.message` to continue.